Last Tuesday Grace, a freelance brand designer, met a prospect for an hour, but her HubSpot deal still looks as if nothing has happened since last month.

The last-activity check in `crm-autopilot`, a skill in Anthropic's small-business plugin, catches this gap. It asks whether the deal's `notes_last_updated` field is older than the most recent real interaction, meaning an email or meeting, with the deal's associated contacts. The evidence needed to flag it is an email thread or calendar event in the last 14 days with one of those contacts that is newer than `notes_last_updated`. Grace's meeting fits.

The skill tells Claude to offer to log the missing activity and not to mark the deal itself. The reason is that logging the activity updates `notes_last_updated` automatically, so recording the meeting also corrects the date.